# Choosing a command in the Commercial Counsel plugin

The commercial-legal (Commercial Counsel) plugin in Anthropic's claude-for-legal repository handles in-house contract work against a team's playbook, meaning its recorded negotiating positions. Once the `cold-start-interview` skill has written the team's practice profile, it has Claude ask "Want to see what I can help with?" and, on a yes, present a specific list of tasks. According to the skill, this one offer fixes two gaps: users don't know what to do first (the cold-start problem), and they don't know what the plugin can do (the value-prop problem). Claude is told to skip the offer when the user already named a concrete first task during the interview.

The list works as a decision guide:

| Your situation | Command |
|---|---|
| Procurement sent a vendor master services agreement (MSA) and you need deviations flagged, redlines proposed and the right approver identified | `/commercial-legal:review` |
| Sales needs an inbound non-disclosure agreement (NDA) sorted to GREEN / YELLOW / RED | `/commercial-legal:review` |
| You want to see what renews in the next 90 days before a cancel-by window passes | `/commercial-legal:renewal-tracker` |
| A contract has several amendments and you need to see how one clause evolved | `/commercial-legal:amendment-history` |
| A proposed change exceeds your authority | `/commercial-legal:escalation-flagger` |
| The deviation monitor flagged playbook positions to revise | `/commercial-legal:review-proposals` |

One command, `review`, covers both vendor agreements and NDA triage; the triage exists so that lawyer time goes only to the NDAs that need it. The last two rows both concern deviations but act differently. `escalation-flagger` sends a deviation to the right approver along with a drafted ask, while `review-proposals` lets you approve or reject pending updates to the playbook itself.